Three levels in Claude for Government can each switch Claude Code off for a user: tenant, organization, and directory group. When the command-line tool (early access) exits at start or just after sign-in because the gateway refused managed settings with a 403, the administrator has to learn which of the three holds the **Claude Code** switch off before turning it on there. The answer is on the **Config** page, under **Compare config across levels**.